Suppose an application wants to turn on a terse mode midway through a Claude API conversation without disturbing its cached prompt. The request below leaves the cached stable core unchanged, byte for byte, and adds the instruction after the history and the latest user turn:

```json
"system": [{"type": "text", "text": "<stable core>", "cache_control": {"type": "ephemeral"}}],
"messages": [
  ...history,
  {"role": "user", "content": "..."},
  {"role": "system", "content": "Terse mode enabled - keep responses under 40 words."}
]
```

The final entry is a mid-conversation system message, which Claude Sonnet 5 does not support but models like Claude Fable 5.1 do.